`continue_unthreaded` is a setting for the SDK helper that manages message threads (beta) on the Claude Messages API. With it, the helper sends without the `thread` field if the API refuses threads, as it can for an organization with HIPAA readiness enabled. Python passes it as `unsupported_request_behavior`, and TypeScript as `unsupportedRequestBehavior: "continue_unthreaded"`.

```python
thread = client.beta.messages.thread(
    model="claude-opus-5-6",
    max_tokens=16000,
    system="You are a support agent for Acme. Keep replies short.",
    unsupported_request_behavior="continue_unthreaded",
)
```